# Reported or ignored: close cases in anthropic-sdk-python reviews

REVIEW.md in the anthropics/anthropic-sdk-python repository tells reviewers what to report as Important and what to leave alone. Several rules sit near each other and point in opposite directions.

| Topic | Report as Important | Do not report |
|---|---|---|
| Undeclared keys | Code that drops keys a model does not declare from tool input Claude wrote | Keys a parsed model does not declare, which stay on the parsed object |
| Examples and docstrings | A `*Param(...)` constructor in a Markdown doc or in `examples/` | `from anthropic` in a docstring's example code; `Args:` in an `__init__` docstring that repeats the async twin's `__init__` |
| Omissions | Formatting that `./scripts/format` would change, such as missing blank lines between tests, which CI does not check | A platform client constructor argument left out of `copy()` when `__init__` only uses it to derive another argument, such as `base_url` |

In Markdown docs and `examples/`, request params are dict literals, as in the README's first request:

```python
message = client.messages.create(
    max_tokens=1024,
    messages=[
        {
            "role": "user",
            "content": "Hello, Claude",
        }
    ],
    model="claude-opus-5-6",
)
```

Absent checks also belong in the right-hand column. Reviewers neither report nor suggest, as an idiom or for robustness, a missing runtime check of an API response, a missing runtime type check of input the caller's types cover, or missing client-side validation. Two exceptions apply: a value that decides a security or permission question, and reading into an error body that may not be an object, where the read would otherwise throw, with the fields read passing through as-is. Reviewers also skip what an application can do to its own process, credentials or telemetry.